# How to turn off researcher feedback for Claude Science

These steps are for an Owner of a Team or Enterprise organization that has used the Claude Science desktop app. The standalone app has closed (access ended December 16, 2026, or January 8, 2027 for Enterprise), and Claude Science is now in Claude.

## Steps

1. Open **Organization settings**.
2. Go to **Data and privacy**.
3. Turn off the **Rate chats** toggle. Researchers can then no longer provide feedback.

## The feedback involved

**Safety feedback.** When Claude's safeguards pause a chat in the desktop app, a **Chat paused** card appears, and a member can choose to send feedback from it. The submission holds an optional comment and a copy of that conversation, with known credential formats and email addresses redacted. Members see a reminder before submitting. Anthropic receives it for future improvements to its safety systems, and does not accept it from organizations with HIPAA compliance or customer-managed encryption keys.

**Reply ratings.** While **Rate chats** is on, someone in the organization who has used Claude Science with their personal account and rates a reply on claude.ai or in Claude Desktop sends Anthropic the whole current conversation, for future improvements to its products and safety models.

## Related controls

Usage telemetry and error reports have a different switch: a device setting turns them off, along with feedback. They contain app, device, and timing data, and telemetry events add account and organization identifiers. Conversation content, file contents, and file names are not included.

The no-training commitment comes from the contract. Under the Commercial Terms of Service for Team and Enterprise plans, Anthropic may not train models on Customer Content, and may use content to improve its models only if the organization expressly chooses to allow it.